**Drugs and trials in the AdisInsight connector: a comparison**

The AdisInsight connector for Claude, powered by Springer Nature, covers two kinds of subject matter, pharmaceutical drugs and clinical trials. Its Claude marketplace listing gives each kind its own search criteria, and its tool names fall into matching pairs.

| | Drugs | Clinical trials |
|---|---|---|
| What users do | Search and explore drug pipelines | Find clinical trials |
| Criteria | Developer, therapeutic area, development phase, mechanism of action, and 40+ parameters | Compound, sponsor, indication, phase, and status |
| Tool names | `search_drugs`, `get_drug`, `search_drug_companies` | `search_trials`, `get_trial`, `search_trial_companies` |

A pipeline here is a set of drugs under development, and an indication is the condition that a treatment is meant for. Phase appears on both sides: pipelines can be searched by development phase, and trials can be found by phase. The responsible organization also appears on both sides under different names, as the developer of a drug and the sponsor of a trial.

Six of the connector's seven tools appear in the table. The seventh, `generate_chart`, is the only one whose name mentions neither drugs nor trials.

On the drug side, the listing also describes detailed drug profiles. A profile includes the drug's development history, its adverse events and its regulatory milestones. The listing gives no comparable list of contents for an individual trial.